**Removing prompt text with vim keys in Claude Code**

To cut a Claude Code prompt up to the next comma on the current line in vim NORMAL mode, type `dt,`; to remove that comma as well, type `df,`. Clearing from the current line down to the last line takes `dG`, and up to the first line takes `dgg`. The current line and its neighbor go with `dj` (below) or `dk` (above). For smaller cuts, one character is `x`, a whole line is `dd`, the rest of the line is `D`, and the word-sized deletes are `dw` (word), `de` (to end of word) and `db` (back).